**Q: I keep eyeballing Claude's answers to decide whether a prompt change helped. People tell me to use a "grader." What is that?**

A grader is the piece of a prompt evaluation workflow that takes the model's output and hands back measurable feedback about it. Claude Academy's course on Claude with Google Cloud's Vertex AI presents graders as the way to get an objective signal about output quality. The feedback is typically a number between 1 and 10, where 1 represents poor quality and 10 represents high quality. That scale is the usual convention, and the defining requirement is that the feedback is measurable. The scoring itself can be done by custom code, by another AI model, or by a person reviewing the output.